For each plugin marketplace in a Claude Enterprise organization, the Claude API reports what it is (`id`, `name`, `created_at`), who it belongs to (`owner`), where its Plugins come from (`source`), its default install setting (`default_installation_preference`) and how synchronization last went (`sync_status`, `last_sync_ended_at`, `last_sync_read_sha`). A tenth field, `type`, never varies from `"plugin_marketplace"`. Together these make up the plugin marketplace object, returned in the `data` array by List Plugin Marketplaces. The Plugins API does not serve Claude Platform (Claude Console) organizations or those with HIPAA readiness enabled.